**A customer's bill, the app's workspace**

Charging a request to a customer doesn't move it into the customer's workspace. With Claude Platform OAuth (beta), the customer on a `billing:attribution` connection pays for `/v1/chat/completions` and `/v1/messages` calls made with that connection's access token, yet the caller is still the app's operator service account. The token isn't a general credential either, as endpoints beyond its documented list turn it away. The workspace in which it runs is the app's default workspace, exposed in the API as `connection_token_workspace_id`.